A request such as "move closing on the Brooks contract to Aug 19" alters the terms of an offer that is already in TurboOffice. Work of this kind, meaning anything done to an existing real estate offer after it is in place, is treated as one category whether the offer is "ours or theirs". Within the Turbooffice plugin from the Claude marketplace, the skill responsible for it is contract.